An architecture studio has 28 people who want to use Claude, and the office manager, Tomás, is deciding whether to book a call with a salesperson or simply sign up.

Headcount settles it. The Claude Enterprise plan has two purchase routes with different minimums. The self-serve plan is purchased online at claude.ai/create/enterprise and requires at least 20 seats. The sales-assisted plan is purchased through Anthropic's Sales team and requires at least 50 seats. With 28 users, the studio clears the self-serve minimum but falls short of the sales-assisted one, so Tomás goes to claude.ai/create/enterprise and purchases the plan there. An organization with 50 or more seats meets both minimums and can take either route, since features and seat pricing are the same on both.